A champion who lands at a company that is a customer, or that has an open opportunity, is news for that company's owner, and Claude should pass it to the owner instead of proposing outreach. Where neither condition holds and the job change is worth acting on, two follow-ups are on offer: outreach via compose-outreach, or enrollment via contact-actions. Both are skills named in the Common Room plugin's contact-research skill, which gives Claude this routing.